Before his team adds a new tool to Claude, an engineering manager likes to know who built it and where it sits in the catalog. A teammate has suggested one for working with Java code, so he opens its marketplace page to check.

The listing for MSApps Java LSP answers both questions. It names MSApps as the maker and files the plugin under two categories in the Claude marketplace, Engineering and Code. Its developer tier is Verified. According to the marketplace, Verified plugins come from developers whose identity Anthropic has verified, so the label tells him that Anthropic has confirmed who the developer is. A "Learn more" link beside the tier explains further. The plugin itself offers Claude compile errors, go-to-definition, find references and type info for Java through the Eclipse JDT Language Server (jdtls).